Hannah, a backend engineer at a coworking space, knows what her room booking tool should say when Claude passes an ID that doesn't exist. She lacks the exact import and doesn't know where the line belongs. Her MCP server, the program that exposes tools to Claude, uses version 2 of the MCP Python SDK.

In that version, `ToolError` comes from `mcp.server.mcpserver.exceptions`, and it is raised inside the function decorated with `@mcp.tool()`:

```python
from mcp.server.mcpserver.exceptions import ToolError

@mcp.tool()
async def book_room(room_id: int, day: date, hour: int) -> dict[str, Any]:
    response = ...  # send the booking to the booking API
    if response.status_code == 404:  # no room has this ID
        raise ToolError(
            f"No room has the ID {room_id}. "
            "Call find_available_rooms to look up the room's ID."
        )
    ...
```

When the booking API answers 404, the raise stops `book_room` and sends Claude the message. Its first line says what went wrong. Its second points to `find_available_rooms`, the server's tool that lists each available room's name and ID.